A `PluginShare` object in the Claude API describes one share of a member-owned Plugin. The member who gave that share is the Plugin's `owner`. So for any share returned by `GET /v1/organizations/plugins/{plugin_id}/shares`, the giver is the member that the Plugin identifies as its `owner`.